The failure spot-check and the repeat-grading check are two quick tests of a grader, the function that scores outputs in a Claude Platform eval. For the first, read a handful of outputs that were marked wrong; if more than roughly one in ten look like grader errors, fix the grader before any full pass. For the second, grade the same output twice; a changed result is grader variance on top of model variance, and it should be measured and reported.